**Detectable change as a sizing rule for Claude evals**

Detectable change, the improvement a team hopes its eval can show, is a second sizing criterion for the input set of a Claude app eval. The first criterion is reviewability: how many cases a person can read. Reviewability alone is not sufficient when the team already knows it will hill-climb, meaning it will improve the app iteratively and score each attempt on the eval. In that situation the set should be sized against the change to be detected as well.